Airwallex Billing has no API to email an invoice, according to the invoice-chase skill in Anthropic's Small Business plugin. Reminders for Airwallex invoices go out through the mail connector, or come back as copy, with the invoice's `hosted_url` as the pay link. When no hosted page exists, `pdf_url` is used instead. The `hosted_url` field is present only for `CHARGE_ON_CHECKOUT` invoices, and an `OUT_OF_BAND` invoice, meaning one paid by bank transfer, may carry only `pdf_url`.